`high` is the default effort level for Claude Fable 5.2 on the Messages API. Effort is one of the Claude Platform settings that exchange cost for intelligence, and a developer can choose it for each request. Defaults are not the same across models: Claude Haiku 5.5 defaults to `medium`. Anthropic's prompt cache duration test on Claude Fable 5.2 ran at `high`, so its per-session costs reflect the model's default.